**MCP skills default for Team and Enterprise plans**

MCP skills, also called Skills over MCP, are skills that an MCP server provides to Claude Code alongside its tools. They turn on by default for Team and Enterprise plans on January 21, 2027. Using them takes Claude Code v2.1.331 or later, and skills from claude.ai connectors take v2.1.347 or later.